**The `allow` echo on the Managed Agents event stream**

The echo of your `allow` confirmation on the session stream is the signal that a Claude Managed Agents client should wait for before running an approved custom tool, if real users depend on that client. A `user.tool_confirmation` sent for a call that has already closed still returns 200, but the server sends no echo for it. The echo can wait for the turn's earlier calls, so answer those calls without waiting for the echo.